A wedding-planning site in PHP drafts vendor emails with Claude. Its developer nulls out `X-Api-Key` on calls that pass through a relay holding the credential, and sets it to a venue's key on others. After the upgrade to the PHP SDK for Claude API version `2026-10-21`, the first group carries the key again and the second carries two.

The SDK now sends the key as `Authorization: Bearer <key>`, so `extraHeaders` must address that header:

```php
// No credential on this request
'extraHeaders' => ['Authorization' => null]

// Another key for this request
'extraHeaders' => ['Authorization' => "Bearer {$otherKey}"]
```

If the key was being suppressed for the whole client, remove `Authorization` in a middleware instead. Code that nulled `X-Api-Key` just to send an authentication token alone should be deleted, as removing `Authorization` would also remove the token.